**Recovering from "The response above may be incomplete"**

Claude Code shows this notice when a streaming request failed while the response was still in progress. It keeps the output that Claude completed, because re-sending the request could run the same tool calls twice. The recovery is the word `continue`. In an interactive session, reply with it directly:

```text
continue
```

In non-interactive mode (`-p`), wait until the connection is stable, resume the session, and send the same word.